Prompting in the user message is a way to encourage parallel tool calls (multiple tool calls in one Claude API response) for one specific request, and it can raise their likelihood on all Claude models. The technique is to reword the request so that the tasks are asked for together:

```text
Instead of:
"What's the weather in Paris? Also check London."

Use:
"Check the weather in Paris and London simultaneously."

Or be explicit:
"Please use parallel tool calls to get the weather for Paris, London, and Tokyo at the same time."
```

The last form names the desired behavior outright.